Keiko, an indie app developer, has several Claude Code sessions passing notes to one another across her desktop and a home server. Each incoming note shows up as a collapsed line, so she can't tell at a glance who sent it or what it says.

Claude Code 2.1.228, released August 11, 2026, improved these cross-session messages, meaning messages that one session sends to another. The sender and the body were displayed inline in place of the collapsed line. For messages sent to Remote Control sessions on other machines, your Remote Control session name was shown as the sender.

After updating to 2.1.228 or later, Keiko can read each note directly in the conversation. A message from her desktop to the Remote Control session on the server carries her Remote Control session name as its sender.